**Atlar**

Atlar describes itself, in its listing in the Claude marketplace, as "the AI-native treasury platform for finance teams." The listing says that the platform brings five areas of treasury work together: cash management, payments, forecasting, bank reconciliation and investments. It covers these areas across 100+ countries of bank and ERP (enterprise resource planning) connections. Atlar appears in the marketplace because it has a connector that lets Claude query a user's live Atlar data.